**Does the normal EFS onboarding flow apply to every customer we have?**

*Most are new, but one already has a user profile and another wants their own bucket.*

Only your new customers fit it. On Claude Models on Google Cloud (Google managed), the standard onboarding for Enterprise Frontier Safeguards (EFS, in beta) assumes a new end customer who uses your product and your bucket. The other two are special cases: an existing profile gets marked as eligible instead of recreated, and a customer who needs their own bucket follows a separate procedure.

Change credentials before onboarding anyone. Clear the admin token from storage setup:

```bash
unset ANTHROPIC_AUTH_TOKEN
```

Next, leave the admin profile. Then sign in to your default workspace with the `ant` CLI, or use another credential for onboarding calls.